**What a compaction request needs from the conversation (Claude Messages API)**

Compaction in the Claude Messages API needs something to work on: `messages` must contain `user` or `assistant` content to summarize or adopt. Without any, the API answers with HTTP 400 and the code `compaction_nothing_to_summarize`. The end of the request matters too. If its last turn is an unfinished `assistant` turn, the status is again 400, and this time the code is `compaction_incomplete_turn`.